**"How this was made - more.txt" and missing figure scripts**

"How this was made - more.txt" is the file where Claude finds a figure's saved script after you re-add work from the Claude Science desktop app. Work added to Claude on or before December 16, 2026 may have figures without their scripts. To restore them, quit the Claude Science app, reload claude.ai/move-claude-science, and add your work again. Next, start a new chat in the project and ask Claude to use the figure's saved script in that file. The repair isn't possible if you've since shared, upgraded, or archived the project.